# Briefing: dependencies that look safe under a quick check

This briefing covers cases where the `oss-review` skill, in the ip-legal plugin of Anthropic's claude-for-legal repository, asks for a closer look than a license label gives.

**Software that never ships.** The skill says most copyleft does not trigger for internal-only software, since nothing is distributed, and it still counts permissive attribution as good hygiene. AGPL is the stated exception when users outside the company interact with the software over the network.

**Components behind an API.** A network API call does not trigger most licenses. Under AGPL's network-interaction clause, however, serving software over a network is distribution, so an AGPL component sitting behind an API in a microservices architecture still triggers.

**MPL files.** Copyleft under MPL reaches only the modified files rather than the whole work, so the review checks whether any copyleft files were modified.

**Visible source code.** SSPL, BUSL, Commons Clause, Elastic License, Confluent Community and the fair-source family are source-available, non-OSI licenses, and the skill says they are not open source. Each restricts commercial use, competing-service use or both, and must be read individually.

**Unclear terms.** Proprietary, vendor-specific or missing licenses, and license files that conflict with headers, fall under "other / custom / unknown" and are never permissive by default.

**Four flags.** Claude is told to mark dual-licensed packages, where the license chosen may change obligations; deprecated packages, where the question is whether a supported replacement exists; permissive packages with a copyleft transitive dependency; and packages that changed license recently. Redis, MongoDB, Elastic and HashiCorp are the named examples, and the pinned version must be under the license the team thinks it is.